**A prompt for one colleague, a support request for another**

Two administrators compare notes after approval. The one on Claude Platform was asked by the Verification Portal how each organization is used, and took care with **Customer use** because the company can't reverse it alone. The one on Claude Platform on AWS saw no such question and had to ask the account team or support to set the value, as a company on Claude Models on Google Cloud (Anthropic managed) also must. Both were handling the same thing: the internal use or customer use setting in setup for Enterprise Frontier Safeguards (EFS), a beta program.